**Where complex questions and PRD reviews go**

Product legal questions with multiple issues, or in a novel area, are too complex for a same-minute verdict, so Anthropic's product-legal plugin sends them to launch-review or feature-risk-assessment. Reviewing a PRD, a product requirements document, has one destination: launch-review. Both exclusions are written into the skill that would otherwise field a quick question, `is-this-a-problem`, found in the claude-for-legal repository on GitHub.